**`tokenEndpoint` versus `mcpServerUrl` (Java vault credentials)**

`tokenEndpoint` is the OAuth token endpoint of a new MCP credential in a Claude Managed Agents vault (beta), and it is set on `BetaManagedAgentsMcpOAuthRefreshParams`. `mcpServerUrl` is a different address, that of the MCP server, and it is set on `BetaManagedAgentsMcpOAuthCreateParams`. The Slack values in the Anthropic Java SDK show the difference:

```java
BetaManagedAgentsMcpOAuthCreateParams.builder()
    .mcpServerUrl("https://mcp.slack.com/mcp");

BetaManagedAgentsMcpOAuthRefreshParams.builder()
    .tokenEndpoint("https://slack.com/api/oauth.v2.access");
```